**Which settings a saved MCP server brings to a CLI run**

Headers, timeouts, OAuth, protocol era, and roots saved for a server in a file carry over to the connection whenever the MCP Inspector CLI client takes its server from that file, and the resolution matches the TUI and the web client exactly. To send different headers for one run without losing the saved timeouts or OAuth, add the `--header` flag, which overrides the file's headers for that run.

```bash
mcp-inspector --cli --config ./mcp.json --server myserver --method tools/list
```